"Allow network egress to package managers only" is a network option that Claude Team and Enterprise owners can choose for code execution and file creation, the feature that lets Claude run code to build files. It lets Claude access approved package managers, including npm, PyPI and GitHub, to install the software packages a task needs. The option balances functionality with security, although some advanced features may be limited under it.